Version 4.20 of the Common Weakness Enumeration (CWE) catalog, which The MITRE Corporation publishes at https://cwe.mitre.org/, is the origin of a set of third-party data shipped in a Claude Code plugin. The CWE Terms of Use govern how that data is used. The plugin carrying it is Claude Security, kept in the GitHub repository anthropics/claude-plugins-official, whose third-party notices name both the catalog version and the terms.